The `exists` operator lets a rule in the Claude Office add-in's `access_policies` match on whether a file has a sensitivity label at all, rather than on a particular GUID. To make the add-in refuse unlabeled files, the rule uses this identifier:

```json
{ "type": "mip_label_guid", "exists": false }
```

On the `uploaded_file` resource type, the same identifier also matches formats that can't carry a label, including images, CSV and plain text. A screenshot is refused as a result.